**Q: Spotify Ads by Markifact is audio ads only, right?**

No. The Claude marketplace listing for the Spotify Ads by Markifact plugin names four ad formats: audio, video, display and carousel. The building is done by Markifact's Spotify Ads MCP, the component behind the plugin. According to the listing, it also builds the levels above the individual ad, namely campaigns and ad sets. One condition applies to all of this work, whichever format you choose: the listing says every change waits for the user's approval.